`provider_config.aws` is the AWS block of `anthropic_external_key`, the Anthropic Terraform provider's CMEK external key config resource. It has two fields: `kms_arn`, the full ARN of the AWS KMS key, and `region`, the AWS region, which is derived from `kms_arn` if omitted. On Claude Platform on AWS, alias ARNs are rejected, and your organization's own key must be a single-Region key. The ARN below is a sample.

```terraform
provider_config = {
  aws = {
    kms_arn = "arn:aws:kms:us-east-1:111122223333:key/abcd1234-5678-90ab-cdef-000011112222"
    region  = "us-east-1"
  }
}
```